Every failed request in a chess-training app goes through one retry wrapper that waits, tries again and waits longer. For one player, the call that renews their Claude login has looped for two days while the app still shows them as logged in.

The app relies on Sign in with Claude (beta), and the failing refresh returns `invalid_grant`. That error calls for a state change: the player should be treated as signed out. It appears when the player unlinked the app, clicked **Log out of all devices** on claude.ai, or when the refresh token expired or was replaced.

The developer takes `invalid_grant` out of the retry path, marks the player's session as signed out, and offers a new sign-in with offline access, the approval that lets an app keep its access. Since Anthropic sends no notice when a link ends, this failed refresh is the signal to act on.